# The init message in the TypeScript Agent SDK

The TypeScript Agent SDK (`@anthropic-ai/claude-agent-sdk`) describes a session's setup in its system initialization message, whose type is `SDKSystemMessage`. Two fields identify it: `type` is `"system"` and `subtype` is `"init"`. Both checks are needed, because `SDKCompactBoundaryMessage` also has `type: "system"`, with the subtype `"compact_boundary"`.

```typescript
import { query } from "@anthropic-ai/claude-agent-sdk";

for await (const message of query({ prompt: "Hello", options: {} })) {
  if (message.type === "system" && message.subtype === "init") {
    console.log(message.model, message.cwd, message.tools);
  }
}
```

Fifteen fields are required: `type`, `subtype`, `uuid`, `session_id`, `apiKeySource`, `claude_code_version`, `cwd`, `tools`, `mcp_servers`, `model`, `permissionMode`, `slash_commands`, `output_style`, `skills` and `plugins`. The last of these is an array of `{ name, path }` objects.

Eight more are optional, and code has to tolerate their absence: `agents`, `betas`, `terminal_slash_commands`, `plugin_errors`, `fast_mode_state`, `fast_mode_disabled_reason`, `effort` and `capabilities`.

Two of the optional fields concern fast mode. `fast_mode_state` reports the fast mode state of the session. When something blocks fast mode, `fast_mode_disabled_reason` names the check responsible, and that second field requires Claude Code v2.1.219 or later.

`effort` is unusual because the type declares it but an SDK application never receives it. The field holds the effort level set for the session's next turn, which is one of `"low"`, `"medium"`, `"high"`, `"xhigh"` or `"max"`, or `null` when Claude Code sends no level. Claude Code fills it in only on the init message that goes to Remote Control clients and leaves it off the init message your application reads. It requires Agent SDK v0.3.234 or later.